**Q: My team already knows which agent we want to build, and it doesn't match any of the prepared scenarios in Anthropic's agent-sdk-workshop. Is there a track for us?**

Yes. Choose the Freeform breakout, subtitled "Build Your Own". Breakouts are the agent-building exercises in the agent-sdk-workshop repository, and Freeform is the one meant for participants who arrive with their own use case. It is a blank canvas with the full component library available, so you decide which tool categories and sub-agents your agent gets. Expect more setup than in the other breakouts: nothing is pre-selected, the system prompt starts empty, and you supply the mock data by copying it from another breakout or writing it yourself.